A real-estate listing tool gets property photos from three places. Agents pick files on their laptops, partner sites publish pictures at public addresses, and some photos were uploaded to Anthropic earlier. The developer was about to download everything and convert it all into one format before asking Claude to describe the rooms.

The Anthropic C# SDK accepts all three origins directly. An image travels in an `ImageBlockParam`, and that block's `Source` property holds one of three types:

- `Base64ImageSource` carries the image data inline as a base64 string, which suits the laptop files.
- `UrlImageSource` holds the web address of an image, which suits the partner pictures.
- `FileImageSource` holds a Files API id, which suits the photos that were already uploaded.

The tool can therefore pick the source type per photo. Each resulting `ImageBlockParam` goes into the `List<ContentBlockParam>` that forms the user message's `Content`.